**`system` and `tools` changes under preserved thinking**

The top-level `system` prompt and the set of `tools` are part of what each `thinking` block's `signature` records on Claude models with preserved thinking, such as Claude Fable 5.1, Opus 5.5 and Claude Haiku 5.5. The Claude API recomputes that record from the request and requires a match. A re-rendered system prompt therefore breaks preserved thinking, and so does a tool list that grows when a plugin connects. Neither case needs any change to the messages themselves.